**Retry pattern for Zoom Camera Mode draw failures?**

The Zoom plugin's Layers API reference (anthropics/knowledge-work-plugins) shows one, as a fallback for the race condition in which draw calls may fail before CEF (Chromium Embedded Framework) has initialized. Its preferred approach is to wait for the `onRenderedAppOpened` event. The fallback helper retries with exponential backoff:

```javascript
async function drawWithRetry(drawFn, maxRetries = 5) {
  for (let i = 0; i < maxRetries; i++) {
    try {
      await drawFn();
      return;
    } catch (error) {
      if (i === maxRetries - 1) throw error;
      await new Promise(r => setTimeout(r, 200 * Math.pow(2, i)));
    }
  }
}
```

`maxRetries` defaults to 5. After failed attempt `i`, counted from 0, the helper waits `200 * Math.pow(2, i)` milliseconds, so the delay doubles each time. If the last attempt fails, it rethrows the error.